Auto mode in Cowork cloud sessions treats one kind of hook result differently since Claude Code 2.1.314, which shipped on October 30, 2026. The release made a hook's allow of an MCP (Model Context Protocol) tool call count as no answer. With the hook's allow set aside, the decision about the call passed to the classifier or to a permission prompt.